**Why the preserved-thinking check may not run**

The preserved-thinking check, which makes the Claude API compare `thinking` blocks with their preceding conversation on models such as Claude Haiku 5.5, can fail to run for a request for four reasons apart from a gateway stripping data. The model id may be wrong. The platform may lack the thinking-binding controls. The beta header, which carries `thinking-binding-controls-2026-08-01`, may be missing. The field may be misspelled. These are the suspects when the Python probe `drop_block_probe.py` prints `NOT WIRED`.